Nobody at a furniture maker has time yet to read through concerning conversations, so the developer of its internal parts-lookup assistant hunts for a switch that keeps Anthropic's reviewers on duty for the first month.

Enterprise Frontier Safeguards (EFS, in beta) on Claude Platform on AWS doesn't allow that overlap. Anthropic Human Review, in which a small, specialized team at Anthropic reviews prompts and responses, is always off under EFS. The Claude Console turns it off for the workspace when you save the EFS settings on the Data retention page. Once that change takes effect, the Anthropic team no longer reviews new prompts and responses from the workspace, and reviewing Safety Cases becomes your team's job.

Name the reviewers before you save. They read Safety Cases in the bucket selected under **Safety Case and Transcript storage**.